A Linked billing refusal inside a Claude API message batch produces no charge. Linked billing is the beta Claude Platform OAuth feature that bills Claude usage to a customer's own organization, and Message Batches don't support billing a customer. When a batch request is marked for the customer, it's refused with an `errored` result and an `invalid_request_error`. The customer isn't billed for it, and the cost doesn't fall back to your organization either.